Three steps make up a complete interrupt exercise in Claude Managed Agents. First, the client watches the stream and sends `user.interrupt` the moment `span.model_request_start` appears. Second, it drains events until the session is idle, which is needed because the session carries on to a safe boundary before stopping. Third, it verifies the outcome by calling `sessions.retrieve()`. The TypeScript reference example that follows this sequence is `interrupt.ts`.